**Testing the languages a product needs**

Before shipping in a given language, a developer should test Claude in it, because Claude is capable in many languages that have no published score. Scores are published for Arabic, Bengali, Chinese (Simplified), English, French, German, Hindi, Indonesian, Italian, Japanese, Korean, Portuguese (Brazil), Spanish, Swahili and Yoruba. Those 15 entries make up Anthropic's Global-MMLU multilingual table for Claude.